**Q: Our client retries everything with backoff. Will that clear the occasional invalid thinking signature 400 on Claude Fable 5.2?**

It won't. With `thinking.block_binding.prefix_mismatch_behavior` set to `"error"` under the `thinking-binding-controls-2026-08-01` beta header, the Claude API runs the preserved-thinking prefix check, which requires the system prompt, tools and earlier messages to match what each replayed `thinking` block recorded. A request that fails is rejected with a 400 before any output, and resending the same body fails the same way. The request has to change. The error text suggests removing the block or setting the behavior to `"drop_block"`, which loses the reasoning after the edit point. To stop the failures at their origin, find the code that edits earlier turns.